**Entries with glob characters have two readings in srt**

In Anthropic Sandbox Runtime (srt), a filesystem entry that contains `*`, `?`, `[` or `]` is read as a pattern. It is also read as the path it spells, provided the part holding those characters exists on disk. A deny covers every reading, and an allow allows every reading. With a folder `/work/[WIP] project` present, the entry below is both the pattern as written and the pattern `**/.env` applied beneath that folder.

```json
"denyRead": ["/work/[WIP] project/**/.env"]
```